**`hook_callback_failed` (Claude Agent SDK)**

`hook_callback_failed` is the `tag` on the `SDKInformationalMessage` warning that an app receives when one of its hook callbacks throws or returns output that fails validation. Hooks are callback functions that run your code in response to agent events. On most events, the default is that the action still goes ahead after such a failure. A crashing `PreToolUse` guard therefore doesn't stop the tool call, which continues to the normal permission flow. Python apps read the `tag` value from `SystemMessage.data`.